A first-time peer reviewer has a list of statistical problems in a manuscript, found when Claude reran the analyses on the authors' data. Her draft report reads like an indictment, and she worries that the authors will get defensive and fix nothing.

Claude in Claude.ai can turn the statistical or methodological problems it found into constructive reviewer comments, balancing specificity with encouragement so that authors understand what needs fixing. In the same conversation as the verification, she sends a follow-up:

```
Turn these statistical problems into helpful reviewer comments that are
clear about what needs correcting but encouraging about how to fix it.
```

The prompt asks for both halves of a useful comment: a clear statement of what must be corrected, such as a test that doesn't suit the data, and an encouraging account of how the authors can fix it.